A team lead on a small research desk is writing a cheat sheet for new hires. A Claude add-on for economic data has typed shortcuts, and he wants the full set on one card so that nobody has to guess at names.

The FXMacroData plugin for Claude provides six slash commands, so called because each name begins with a forward slash:

```
/connection-check
/currency-context
/macro-brief
/macro-research
/pair-brief
/release-context
```

On the card he can group them by purpose. One, `/connection-check`, checks the hosted connection. Two produce overviews: `/macro-brief` builds a sourced macro brief, and `/pair-brief` covers an FX pair. Two supply background, with `/currency-context` for currency history and `/release-context` for scheduled releases. The remaining command, `/macro-research`, routes a macro research question through the available FXMacroData tools.